**Capture-only mode: do I need scanning logic at all?**

*So here's our situation. We have Claude Enterprise, and we'd like conversation transcripts to land in our own storage as they happen. Nobody wants to judge or stop anything. Does an Inference hooks server have to make real decisions?*

It doesn't. Inference hooks send each governed request to your server as a signed `POST` carrying the transcript, called a frame. An always-allow archive answers every frame with the same verdict, with no conditions:

```json
{"action": "allow"}
```

Once that response has gone out, the server persists the frame. You get transcripts in real time and your server never denies a request. A verdict is still required, though: a timeout or non-200 status is a webhook failure, and your organization's failure handling setting then decides whether the request is blocked or proceeds.